**`oidc.scope_on_refresh` (Claude apps gateway)**

`scope_on_refresh` makes the Claude apps gateway send `scope`, with the same list as the sign-in request, when it exchanges a refresh token. The default is `false`, meaning the refresh request omits `scope`. Most identity providers (IdPs) return an id_token on every refresh and don't need it. Set `true` for an IdP that returns one on refresh only if asked for `openid` again, as Okta documents for its refresh grant. Lacking an id_token, every refresh depends on the userinfo endpoint accepting the refreshed access token. The gateway server needs Claude Code v2.1.260 or later.

```yaml
oidc:
  scope_on_refresh: true
```